**After installing math-proof, do I need to change any Claude Code settings?**

Yes. Anthropic's math-proof plugin asks you to add this block once to `~/.claude/settings.json`, or to `.claude/settings.json` in the directory you run from if you want it limited to that directory:

```json
{
  "env": {
    "CLAUDE_CODE_MAX_OUTPUT_TOKENS": "128000",
    "CLAUDE_CODE_DISABLE_BACKGROUND_TASKS": "1",
    "CLAUDE_ASYNC_AGENT_STALL_TIMEOUT_MS": "14400000"
  }
}
```

The first line allows long responses. The second turns background tasks off, which keeps sub-agents in the foreground. The third gives a silent worker sub-agent four hours before it is cut off. Every session that reads the file is affected, so remove the lines when you stop using the plugin.